**Crediting the right party in a blog post**

A solo developer is writing up why her gardening-log app uses Claude. Her draft says that OpenAI and Scale AI measured the GDPval and SWE-bench Pro scores she found in Anthropic's "Optimizing for cost and intelligence" guide.

The draft confuses who created a benchmark with who ran it. GDPval was published by OpenAI, SWE-bench Pro by Scale AI, and WideSearch by Wong et al., all in 2025. The results in the guide, except where a reference says otherwise, come from Anthropic's internal runs of those benchmarks.

Her post should say "Anthropic-internal run" and check the numbered reference for each benchmark. The details there affect comparisons. The SWE-bench Pro subset was selected for compatibility with Anthropic's evaluation harness, and its scores are not comparable to the public leaderboard. A Claude model graded GDPval, so absolute scores may differ from published results.